Did your company negotiate an agreement with Anthropic, and does it cover Microsoft Foundry? If both answers are yes, that agreement is the place to look for the data use terms on your Claude calls through Foundry. Otherwise, Anthropic's data use terms for those calls are found in two published documents, the Commercial Terms of Service and the Data Processing Addendum.